**Q: Before I look at adapting it: `k12-lesson-plan-creation` is Apache-licensed, isn't it? And who holds the copyright?**

Yes, the license is Apache-2.0. The `k12-lesson-plan-creation` skill, in the anthropics/k12-teacher-skills repository on GitHub, carries two 2026 copyright notices, one for Anthropic, PBC and one for Learning Commons. The `license` field at the top of its SKILL.md file reads:

```yaml
license: "Copyright 2026 Anthropic, PBC · Copyright 2026 Learning Commons · SPDX-License-Identifier: Apache-2.0. Complete terms in LICENSE and NOTICE."
```

As that line says, the complete terms are in the LICENSE and NOTICE files. The repository's README adds that, where noted, its materials were co-developed by Anthropic and Learning Commons.